A QA engineer named Tobias wants Claude to run against a local test folder on a timetable he would write as a cron expression. In the **New scheduled task** dialog of Claude Code Desktop, he expands **Advanced settings** and turns on **Only on this computer**, so the task runs on his machine. The **Trigger** card then offers Hourly, Daily, Weekdays and Weekly, with nowhere to type cron.

Nothing is broken. That card shows those four presets for a local scheduled task. Tobias picks one, clicks **Create**, and on the task's detail page clicks the pencil icon to open the **Edit** form. There he can switch to **Custom**, which takes a cron expression, or to **Manual**, which has no schedule.

The **Edit** form and the full-page form for new local tasks both offer all six schedule options. Local scheduled tasks need Claude Desktop 1.1.5368 or later.